**Q: Told to run `ant profile activate default` before Terraform, but I've never made a profile called `default`. Now what?**

Create it by logging in under that name:

```
ant auth login --profile default
```

Each login makes its profile the active one, so no further step is needed. Once a `default` profile exists, `ant profile activate default` is how you return to it.

The goal is to make a workspace login the active `ant` profile. At a terminal, the default (unaliased) block of Anthropic's Terraform provider uses the active profile for the Claude API. Check your shell as well: a variable earlier in the credential lookup order, such as `ANTHROPIC_API_KEY`, wins over a login, so unset it.